A Linked billing access token (Claude Platform OAuth beta) takes the place of your operator service account's credential on a call to Claude. How you present the customer's token depends on the client:

* Anthropic SDK: pass it as the authentication token when building the client.
* `ant` CLI: set `ANTHROPIC_AUTH_TOKEN` for the command.
* HTTP: send it as a bearer token in `Authorization`, with no `x-api-key` header.

In Python:

```python
client = anthropic.Anthropic(auth_token=customer_access_token)
```

Unset `ANTHROPIC_API_KEY` wherever the token is used. Some clients send the key instead, and Anthropic can bill you.